**Dynamic workflows: many agents, arranged in phases**

"Dynamic workflows" names the Claude Managed Agents feature (beta) in which an agent writes a program, called the workflow, that runs many agents in phases and combines what they return. It's meant for work made of many pieces, such as a review of hundreds of documents or a cross-check of many sources. The agents can work at the same time, so a long task can complete sooner than it would if one agent handled each piece in turn. The feature belongs to the `multiagent_20261001` type, which Amazon Bedrock doesn't offer.